A departing student has two things in her head that appear in no filing: her client is still weighing a settlement offer, and he prefers to speak Spanish. She wants to know where each belongs when she passes the case on.

The `/semester-handoff` memo template in Anthropic's legal-clinic plugin (anthropics/claude-for-legal) has a place for both. The undecided offer goes under "What's open", which covers decisions pending, research gaps, and open communications such as "awaiting response from opposing counsel's office". The language preference goes under "Client relationship". That part records how often the student has been in touch and whether by phone, email or in person. It also holds context for the next student, including language preference, trust-building notes and circumstances that affect scheduling, and it lists upcoming planned contact or appointments.